**Q: What exactly am I giving up with `--dangerously-skip-permissions` in Claude Code, and how do I use it safely?**

You give up the prompts: with this flag, Claude acts without asking you first. The exception is the set of actions that no permission mode auto-approves, which still applies.

With no prompts to catch mistakes, the isolation boundary is what protects your system. Always run these sessions inside a container, a virtual machine, or the sandbox runtime (a beta research preview that wraps the whole Claude Code process). Those options keep file tools, MCP servers, and hooks inside the boundary. The built-in sandboxed Bash tool alone constrains only shell commands and is not sufficient for fully unattended runs. On Linux and macOS, the flag also requires a non-root user.